`send_by_effective` is the field in the renewal-tracker skill's register (commercial-legal plugin, Anthropic's claude-for-legal repository) that holds the date a cancellation notice must be sent. It is computed from `cancel_by_effective`, the last business day on which notice is effective, less the days allowed for transit:

```
send_by_effective = cancel_by_effective - transit_buffer_days
```

The skill's rule on notice transit time says to fire urgency alerts off this date, because a tracker that alerts on the received-by date misses the deadline.